**What exactly ends up in Claude Code's `assistant_response` telemetry event? Is it the whole API response?**

No. A `claude_code.assistant_response` OpenTelemetry event holds one of two things: the text of an API response, or a message that Claude wrote to the user by calling a tool. The `tool_use_id` attribute distinguishes them. When it is present, the event records a message sent with a tool (Claude Code v2.1.332 or later). When it is missing, the event is a text reply.

Claude Code logs a text reply after an API request that returns text content from the model, and it includes only the response's text blocks. The text goes in the `response` attribute, which is redacted by default.